Before connecting anything, Yusuf, a data analyst who also handles his family's budget, likes to read what operations an add-on actually exposes. His interest is in analysis and looking ahead, so he wants the exact names.

The Claude marketplace listing for PocketSmith Complete Access, the connector that gives Claude access to live PocketSmith data, publishes its tools by name. Those for analysis and forecasting include:

- `cash_flow_forecast`
- `financial_health_snapshot`
- `find_recurring_expenses`
- `forecast_accuracy`
- `get_budget`
- `get_budget_summary`

The listing also shows `get_account`, `get_attachment` and `get_category`. These names line up with what PocketSmith says the connector does: predict future cashflow, provide financial health snapshots, find recurring expenses and review budget performance. Yusuf works with his finances by asking Claude in plain language.